Making the Model Context Protocol (MCP) easier to build on and deploy was the aim Anthropic gave for a set of features it shipped in Claude during 2026, alongside support for new protocol extensions. The set covered interactive UI in conversations, organization-wide connector provisioning, performance dashboards and private-network access. By name, these were MCP Apps, enterprise-managed auth, observability for developers building connectors, and MCP tunnels (research preview).